Helen is an Owner of her design agency's Claude organization. Some time ago she switched simulators off. Now the agency has won an iPhone project, and a developer reports that no phone screen appears when Claude runs the app.

The developer is missing the iOS Simulator pane, the public beta feature of Claude Code Desktop on macOS that streams a simulated device beside the conversation. Restoring it takes one step from each person, in this order:

1. Helen, as an Owner, turns the **Mobile simulators** toggle back on.
2. The developer quits and reopens Claude Desktop.

The pane's other requirements still apply on the developer's Mac, including Claude Desktop v1.24012.0 or later, macOS 15 or later, and Xcode with the iOS platform installed.